**The `fallback_message` iteration type**

`fallback_message` is a `type` value found in `usage.iterations` of a Claude Messages API response that uses server-side fallback (beta). Its presence shows that a fallback model ran. Whether that model answered depends on `stop_reason`, where any value other than `refusal` means it did. The top-level `model` field, `response.model` in the Python SDK, then carries the fallback model's ID. In this excerpt, `FALLBACK_MODEL_ID` is a placeholder for that ID:

```json
{
  "model": "FALLBACK_MODEL_ID",
  "stop_reason": "end_turn",
  "usage": {
    "iterations": [
      { "type": "message", "model": "claude-opus-5-5" },
      { "type": "fallback_message", "model": "FALLBACK_MODEL_ID" }
    ]
  }
}
```